**Fast failure on expired or missing Google Cloud credentials**

Minutes of retries were once the result of running Claude Code with Google Cloud credentials that had expired or weren't there at all. Version 2.1.228, shipped on August 11, 2026, cut that wait so the failure surfaces in seconds. The improvement applies to people who use Claude Code with Vertex AI, and it was made to Claude Code's Vertex AI credential handling.